The owner of an industrial parts supplier enjoys posting on social media and plans to run his whole campaign there. His sales lead doubts that plant buyers will ever see it.

Her doubt matches a rule in the campaign-plan skill of Anthropic's marketing plugin: select channels "based on where your audience is, not where you are most comfortable." The skill, run with `/campaign-plan`, lists five things to consider:

- Where the target audience spends time.
- The buying stage being targeted, since awareness channels differ from conversion channels.
- Budget, because paid channels require spend while owned and earned channels require time.
- Content assets already on hand or possible to produce.
- What has worked in the past, with reference to historical data if it is available.

The owner's personal preference is not among them, so the discussion starts with where plant buyers spend their time.